Hiroshi is planning an MCP server that lets university staff request lab time through Claude under their own accounts. He intends to use OAuth with the service that already manages campus logins, and he wants to avoid discovering halfway through that it won't cooperate.

That service is the identity provider, and it has to work with Claude. Before he starts building, Hiroshi should check it against the requirements in Claude's authentication guide.

One point to look for is how the provider recognizes apps like Claude. Ideally it supports Client ID Metadata Documents (CIMD), the recommended way. If it offers only Dynamic Client Registration, that older method still works with Claude, but it is deprecated in the MCP specification.